The Unity API reference at https://marketplacefront.zoom.us/sdk/custom/unity/index.html and the Zoom Video SDK Unity docs at https://developers.zoom.us/docs/video-sdk/unity/ are two of three references recommended for Unity wrapper work. The third is the wider Video SDK guide in the parent folder's `SKILL.md`. All three appear under Key Sources in `zoom-video-sdk-unity`, a skill of the partner-built Zoom plugin in anthropics/knowledge-work-plugins.